**The tool-clearing edit I saw had a trigger and a couple of numbers filled in, so I assume the compaction edit needs values too. Which fields of `BetaCompact20260112EditParam` must I set in Go?**

None of them. With the Anthropic Go SDK, you can turn on Claude API compaction (a beta feature) by passing a pointer to an empty `BetaCompact20260112EditParam` through the `OfCompact20260112` variant of the edit union. The other required piece is the `compact-2026-01-12` beta on the same request:

```go
Betas: []anthropic.AnthropicBeta{"compact-2026-01-12"},
ContextManagement: anthropic.BetaContextManagementConfigParam{
    Edits: []anthropic.BetaContextManagementConfigEditUnionParam{
        {OfCompact20260112: &anthropic.BetaCompact20260112EditParam{}},
    },
},
```

Both fields sit on `anthropic.BetaMessageNewParams`, which you send with `client.Beta.Messages.New`. If a response includes a compaction block, keep its summary out of logs and user-facing output, because it can hold secrets.